**Turning off unsandboxed retries from inside Claude Code**

By default, Claude can respond to a sandbox block in Claude Code by retrying the command outside the sandbox, using a parameter called `dangerouslyDisableSandbox`. A user who wants to end those retries from within Claude Code runs `/sandbox`, opens the **Overrides** tab, and selects the option named **Strict sandbox mode**. In settings files, strict sandbox mode corresponds to `sandbox.allowUnsandboxedCommands` being `false` with the sandbox enabled.